Launch Radar, a Claude Managed Agent template in anthropics/claude-for-legal, is deployed by exporting an API key and the MCP URLs for its connectors and then running the deploy script with the slug `launch-radar`:

```bash
export ANTHROPIC_API_KEY=sk-ant-...
export LINEAR_MCP_URL=... ATLASSIAN_MCP_URL=... ASANA_MCP_URL=... GDRIVE_MCP_URL=...
../../scripts/deploy-managed-agent.sh launch-radar
```

Only the MCP URLs for trackers that the team actually uses should be set. The orchestrator and `tracker-reader`, the worker that reads tracker tickets, skip any MCP that isn't configured.